Pushing a new commit to a plugin's branch partway through a submission to Anthropic's directory leaves the earlier check result behind, because that result describes a single commit. The checks have to be rerun before the developer moves on. The same holds after a blocking finding has been corrected in the repository and pushed. In both cases the developer selects **Validate** in the portal at claude.ai/directory/manage.